**Cluster permissions that sessions should never hold**

Exec access to pods, read access to Secrets, the power to create, edit, or remove resources in any namespace, and cluster-wide roles could each give a session a route to infrastructure it should not touch. Withhold them from every identity Claude Code sessions can use, including a runner's Kubernetes service account, wherever a cluster hosts runners, the orchestrator for on-demand runners, or the self-hosted Agent Proxy (public beta).